**Is there a fresh output allowance as a script keeps running?**

No. A script's output accumulates toward its limit from the script's start to its end, and the results of the script's calls are totaled over that same span, so early output still counts late in the run. The values themselves aren't raised or lowered either, with a single exception for the time limit of a call that becomes an MCP Task. This is how limits work under async tools in Claude Managed Agents (beta).